Priya administers her company's Claude API organization. A teammate pasted an identifier beginning with `ekey_` into a ticket and asked which encryption key setup it points to. She has the ID and wants the one record behind it.

The Claude API's Get External Key endpoint answers that question. It belongs to the beta organization part of the Claude API reference, and it retrieves a single external key config by its ID:

```
GET /v1/organizations/external_keys/{external_key_id}
```

An external key config is the organization's CMEK record, holding details such as a display name and the key provider's settings. The endpoint looks in the caller's organization, so Priya sends the request as a caller from the organization that owns the config. She replaces `{external_key_id}` with the ID from the ticket and receives that config as JSON.